A finance analyst distrusts graphs she cannot audit. She wants to confirm that the line sloping upward on the morning page matches the numbers actually computed.

The morning-plant-pulse skill in Anthropic's Claude for Manufacturing plugin places a table under every chart on its Trend panel, listing the same values as the chart. The reason is checkability: a table can be checked against the figures block, which covers every number on the page, and a chart cannot.

The charts themselves are inline SVG, built in code with the numbers baked in. They use three house style tokens: `--accent` for the measured series, `--line` for gridlines and `--warn` for the marker on a partial day. A `--warn` marker tells her that the day at that point was partial.